**Pull request: repair the quota panel for Claude runs**

*Background.* Our model comparison tool uses an official OpenAI SDK with its base URL set to `https://api.anthropic.com/v1/`. That routes calls through Anthropic's OpenAI SDK compatibility layer, which is meant mainly for testing and comparing models. Since we added Claude, the quota panel shows blank ceilings and a blank latency column.

*Change 1: ceilings.* The Claude API does not send `x-ratelimit-limit-requests` or `x-ratelimit-limit-tokens`. Its names drop the word `limit-` from the middle: the request ceiling arrives in `x-ratelimit-requests`, and the token ceiling arrives in `x-ratelimit-tokens`.

*Change 2: latency and version.* The panel copied `openai-processing-ms` and `openai-version` into two columns. The compatibility layer returns neither header, so both columns are removed for Claude rows.

```python
def quota_row(headers: dict) -> dict:
    return {
        "request_ceiling": headers.get("x-ratelimit-requests"),
        "token_ceiling": headers.get("x-ratelimit-tokens"),
        "requests_left": headers.get("x-ratelimit-remaining-requests"),
        "tokens_left": headers.get("x-ratelimit-remaining-tokens"),
        "requests_reset": headers.get("x-ratelimit-reset-requests"),
        "tokens_reset": headers.get("x-ratelimit-reset-tokens"),
        "retry_after": headers.get("retry-after"),
    }
```

*Left alone.* The last five lookups in this Python helper are the same as before. Unused capacity still comes from `x-ratelimit-remaining-requests` and `x-ratelimit-remaining-tokens`, both fully supported. The two reset headers, `x-ratelimit-reset-requests` and `x-ratelimit-reset-tokens`, are fully supported too, and so is `retry-after`.

*Note for reviewers.* The limits behind these numbers are Anthropic's standard limits for the `/v1/messages` endpoint.